**Q: Resumable Messages, unfinished turn, no usable token. How do I just redo it from scratch?**

Send the request again with two things left out: the resumption token and the blocks that the unfinished turn produced. That is how you start a turn again under Resumable Messages, the beta feature on the Claude Platform. There is also a step on the client side. Whatever output from the abandoned turn you already showed to the user has to be removed from your display. Starting again is also the route to take when the context window is full, and in that case you shorten the conversation before you send it.